**Q: I'm writing a cleanup job that fetches Claude batch results before they disappear. Which timestamp should the deadline be based on?**

Base it on `created_at`. Results from the Message Batches API stay available for download for 29 days, and the count begins when the batch is created. The `ended_at` field, which marks when processing finished, plays no part in the calculation.

The difference matters for slow batches. Processing can take up to 24 hours, so a deadline computed from `ended_at` could land up to a day too late. Once the 29 days are over, the results can no longer be downloaded, so have your job save them somewhere of your own ahead of that date.